Because several decisions can't be reversed once made, this rollout on Claude Platform on AWS starts with a plan. After planning, you go from the AWS Console into the Claude Console, where the work falls into three stages: buckets and encryption keys get added as cloud resources, the feature is switched on for a workspace, and the result is checked. That sequence is how Enterprise Frontier Safeguards (EFS), now in beta, gets set up.